The delegation-limiting tool description is text on a subagent tool that steers Claude Fable 5.2 away from starting needless subagents. It has three parts: a statement of what a subagent adds to the cost of a session, guidance on when delegating is worth it and when it is not, and directions for briefing any subagent the model starts. Developers adapt it to their own requirements, including the situations in which it tells the model to delegate.